Claude Sonnet 5 prompting patterns remain a reasonable starting point for anyone writing prompts for Claude Sonnet 5.5, and existing Claude Sonnet 5 prompts should perform well on the newer model with no edits. That continuity covers the prompts themselves. Model choice is a separate matter at the top end of difficulty: for the hardest long-horizon work, an Opus model is a better choice than Claude Sonnet 5.5.